**Test and production clusters that report one issuer URL**

Running `kubectl get --raw /.well-known/openid-configuration | jq -r .issuer` on a test cluster and a production cluster may print the same address, such as `https://kubernetes.default.svc.cluster.local`. The shared URL is no reason to combine their keys when connecting them to the Claude API through Workload Identity Federation. Register the test cluster's JWKS and the production cluster's JWKS separately, then bind each federation rule to its own cluster's registration and no other. The outcome is one inline-JWKS federation issuer per cluster.